**Worked example: adding Zoom Phone to a CRM**

Suppose a team wants its CRM web app to place calls, log outcomes and send texts through Zoom Phone. The build-zoom-phone-integration skill, from the partner-built Zoom plugin in Anthropic's knowledge-work-plugins repository, has a rule or scenario for each piece.

First, the team wants a phone inside the CRM itself. Embedded softphone behavior in a web app calls for Zoom Phone Smart Embed under the skill's routing guardrail, and the matching scenario is a CRM softphone pane that uses Smart Embed with contact search/match callbacks.

Next, sales staff want to call straight from a table of accounts or contacts. The click-to-call scenario does this via `zp-make-call`. After the call ends, they need to record how it went, which is the call disposition workflow: `zp-save-log-event` plus a custom notes page.

Texting comes next. The skill's SMS engagement workflow combines `zoomphonesms://` with `zp-sms-log-event`. That scheme is one of two URI schemes, along with `zoomphonecall://`, that the guardrail assigns to click-to-dial or SMS launch from an external UI.

Finally, managers ask for a live view of phone activity and for reports on past calls. The scenario for the live view is a real-time operational board driven by `phone.*` webhook events. For call records, analytics or automation, the guardrail points to the Zoom Phone REST API and webhooks.